**Finding out what kind of Claude Code session you are in**

The values `background job · attached`, `background job · unattended` and `interactive` appear in the `Session kind` row of Claude Code's Status tab. The first two mark a background session and tell you whether a terminal is attached to it; the third covers every other session. The same tab in Settings reports version, model, account and connectivity. The command that opens it is `/status`, and you can run it even in the middle of a response from Claude.

```
/status
```